Home-care agencies can get 24/7 automated operations from agents designed to give nuanced, patient-tailored outcomes instead of pattern-matching to the most common response. Claude's contextual reasoning supports that behavior, while its structured tool calling handles orchestration across an electronic medical record system (EMR) and several communication channels, with protected health information (PHI) safeguarded. Anthropic's Founder's Playbook describes this setup at Zingage, a startup with an AI agent platform.